**A card nobody else can see**

After a planning thread in Slack ended with "someone should draft the agenda," Keiko, a school administrator, saw a card from Claude offering to write it. Her colleague couldn't find the card anywhere.

Under the default **Respond automatically** option, Claude Tag may offer help when a channel thread leaves a concrete next step it could take for someone. The offer appears in that thread, either as a one-line reply everyone can see or as a private suggestion that only that person can see.

Keiko received a private suggestion, labeled "From Claude, only you can see this." Choosing **Yes, do it** starts the work in the thread and posts a message, visible to everyone there, saying she accepted. **No thanks** removes the card, and Claude posts nothing. A suggestion expires after a day, and after that she can @-mention Claude in the thread.